**Q: I'm planning a tutoring tool on the Claude API with long lesson prompts and sessions that run for many turns. What property of a language model affects whether that holds together?**

Look at the size of the context window, which is the amount of text a language model can look back on and reference when it generates new text. With a larger window, the model can process and respond to prompts that are longer and more complex, such as your detailed lessons. A smaller window can hurt your design in two ways. It might limit the model's ability to handle the longer prompts, and it might limit how well the model stays coherent as a tutoring conversation stretches over many turns.